The ranked shortlist in a Claude API cost review orders levers by savings ceiling, meaning the most each could save. It is not a schedule of work, and it should be labeled that way, with the profile evidence shown behind each number. Application follows a fixed sequence instead. Free wins, which cut cost without lowering output quality, come first, starting with prompt caching. Tradeoffs such as effort and model choice come last.